**Troubleshooting a first Linked billing link**

Linked billing (beta, Claude API) connects a customer's Claude organization to one of your user profiles, the records in your organization that stand for customers, once the customer approves your OAuth app. These checks cover common setup mistakes.

**A colleague can't link the app during testing.** An app that isn't live yet can be linked only by people on its **Test users** list. Confirm that the colleague's Claude email address is on it. Confirm too that they have the Admin or Billing role in the organization they're approving for.

**You aren't sure that the test organization qualifies.** The test customer is a second Claude organization of yours, used to see which organization pays. It must pay Anthropic directly. Invoiced billing meets that condition, as does credit that can pay for these requests.

**The approval is refused with `user_profile_already_linked`.** The person selected a Claude organization that is already linked to another of your user profiles. Review your mapping against how the customer's teams work. Teams that share one Claude organization should share one profile, and separate profiles fit only when each team has its own organization.

**SDK or CLI code isn't using your federation settings.** Look for `ANTHROPIC_AUTH_TOKEN` and `ANTHROPIC_API_KEY` in the environment. Either variable wins over federation, so unset both wherever SDK or CLI code should authenticate as your operator service account, the account that sends billed requests. Keep `ANTHROPIC_AUTH_TOKEN` for the places where cURL requests run.